Claude for Teams and Claude for Enterprise are the recommended way for most organizations to deploy Claude Code. With either plan, a single subscription gives team members access to both Claude Code and Claude on the web. Billing is centralized, and no infrastructure setup is required. Organizations that have specific infrastructure requirements can instead compare the other options, such as Amazon Bedrock or Microsoft Foundry.